A math-olympiad solver on Claude Opus 5.5 has Resumable Messages turned on. When a response ends while Claude is still mid-reasoning, the developer's code looks for the half-finished reasoning so that it can save it and replay it in the next request. The code finds nothing to save.

This is how the Claude API treats an unfinished `thinking` block when Resumable Messages is on. The block is left out of the response's `content`, it has no signature, and it can't be sent back. The only thing that continues it is the Resumable Messages token.

The replay logic should therefore go. The solver needs to keep the token and use it to continue, and it shouldn't read the missing `thinking` block in `content` as a bug or try to rebuild that block by hand.